Running many commands against one Model Context Protocol (MCP) server, from whichever shell happens to be open, calls for a connection that stays alive between commands, much as `ssh-agent` holds keys for later use. The MCP Inspector package, `@modelcontextprotocol/inspector`, includes such a tool as a second bin beside `mcp-inspector`. That connect-once command-line client is named `mcpdo`, and its status is experimental.